An appliance-repair company keeps its service manuals on an intranet site. The developer of its technician assistant finds that a shell command from the agent downloads a manual without trouble, while the agent's built-in page-fetching tool can't reach the same address.

The two tools run in different places. With a self-hosted sandbox in Claude Managed Agents (beta), you run a program called a worker, and the bash tool, the file tools, and any custom tools that the worker serves execute inside your network. The web search and web fetch tools run on Anthropic's side, not in the sandbox. Connections to the agent's MCP servers are also made by Anthropic, not by the worker.

For intranet manuals, the developer should have the agent use bash or a custom tool served by the worker, and leave web fetch for public pages.